A wholesale florist's shipping agent on the Claude API sends orders only to addresses on a list that the business keeps, and only after approval is on record. The developer considered injected text a solved problem and planned to pass customer emails through untouched.

The checks in the florist's code do hold, because tool output can't get past them. Tool output can still change which approved step or listed value Claude uses, and when. A crafted email might steer Claude toward a different address that is also on the list.

Three practices lower that risk without removing it. Treat all tool output as untrusted and keep it inside `tool_result` blocks. Have the code say where third-party text came from. Escape angle brackets in that text, replacing `<` with `&lt;` and `>` with `&gt;`, unless Claude must see it exactly.